A two-person team building a recipe-planning app has Access Transparency enabled and no time to run another scheduled job. They worry that the tamper-evident record will lapse unless they check it, and an outside auditor has offered to look at some events.

Verification is optional. Anthropic maintains the organization's transparency log (beta), a signed, append-only record of Access Transparency events, whether or not anyone verifies it. Verifying is how an organization checks the log for itself.

The auditor can do a spot check with the same steps the team would follow. The team hands over a sample of events and an API key with the Activity Feed scope, the scope used to read the log through the Compliance API. Anthropic's open-source verifier has a command for this, `axt-verify events FILE`, which proves that each event in the file is still committed in the log.